**Where the values in a HubSpot social post come from**

A social post staged by the canva-creator skill, in Anthropic's small-business plugin, draws its values from several places. The skill's HubSpot Campaign Staging Reference identifies the origin of each one.

Two of the values are identifiers that HubSpot itself supplies. The first, `campaignId`, is a UUID that comes back as `id` when the campaign is created through `POST /marketing/v3/campaigns`:

```
{ "id": "<campaign_id>", ... }
```

That creation request has its own inputs: `name`, `startDate`, `endDate`, a `utm` object with `source`, `medium` and `campaign`, and `currencyCode`, which is read from the Business context block (`AUD` is the reference's example). Claude saves the returned `id` in order to associate posts with the campaign.

The second identifier, `channelId`, refers to a connected HubSpot Social account and is not the name of the platform. Claude obtains it by calling `GET /marketing/v3/social/channels`, matching the account's `type` against `INSTAGRAM`, `FACEBOOK`, `TWITTER` or `LINKEDIN`, and using that account's `id` field. For a LinkedIn post, the value sent is therefore the `id` of the account whose `type` is `LINKEDIN`.

The creative content comes from outside HubSpot. The string in `content.body` is the approved caption, and the reference caps it at 2,000 characters. The string in `attachments[].url` points to the image and must be a public URL; a Canva export URL, such as the link to an exported PNG, meets that requirement.